A company-fit score of 5 for every single lead is what the lead-triage skill in Anthropic's small-business plugin produces when no lead in a HubSpot portal is linked to a company, and a dimension that flat adds nothing to the ranking. The remedy depends on having a lead-data connector in place, with Apollo and Clay regarded as peers. The skill then looks up companies by business email domain, leaving out gmail, outlook, yahoo, icloud and similar addresses. Its HubSpot reference calls this the enrichment leg.